**Decision guide: what an Enterprise organization does before adopting Chat and Cowork unified**

The new unified Claude experience merges chat and Cowork into one conversation. It is offered on Enterprise plans under the admin setting Chat and Cowork unified. Three questions settle an organization's path.

**1. Is it available to you?** Not yet, if the organization uses zero data retention (ZDR), the HIPAA-ready configuration, or customer-managed encryption keys (CMEK).

**2. What runs today?** The experience depends on two capabilities, Chat and Cloud code execution and file creation. It depends on neither Cowork nor Cowork in the cloud, both of which it is meant to replace over time.

| Current setup | Steps |
|---|---|
| Chat only | Confirm Cloud code execution and file creation is on and turn on Chat and Cowork unified. Cowork and Cowork in the cloud need no separate enabling. |
| Cowork only, or Cowork plus Cowork in the cloud | Turn on Chat first, then Chat and Cowork unified, with Cloud code execution and file creation on. |
| Chat and Cowork | Confirm Cloud code execution and file creation is on, then turn on Chat and Cowork unified. |

**3. Choose now or accept the default?** Existing organizations have the setting off by default until November 16, 2026, when it turns on by default. The default applies only where no admin has turned the setting on or off, so an explicit choice in either direction stays. With Chat or Cloud code execution and file creation off, nothing turns on that day, but after November 16 the experience turns on as soon as both are on. Owners and Primary Owners can switch it off at any time in Organization settings > Capabilities.